The Claude API's Remove User endpoint (`DELETE /v1/organizations/users/{user_id}`) answers a successful removal with HTTP status 200 and a JSON body like this example:

```json
{
  "id": "user_01WxYzAbCdEfGhJkMnPqRsTu",
  "type": "user_deleted",
  "user_id": "user_01WxYzAbCdEfGhJkMnPqRsTu"
}
```

Both `id` and `user_id` hold the same user ID. Of the two, `id` is deprecated and `user_id` is the one to use.